The transcript viewer in Claude Code, opened by pressing `Ctrl+O`, is where a user reads the JavaScript that Claude wrote in Code Mode. Code Mode is the experimental feature in which Claude makes tool calls from code. Each piece of code shows up in the viewer as a collapsed **Code** row, along with a hint for how to expand it. The conversation itself displays the tool calls, such as an edit's diff, and leaves the code out.